Each directory or file that a Model Context Protocol (MCP) client offers a server to operate on is identified by a mandatory `uri`. The client may add a readable `name`, which helps with display or with referring to the location elsewhere in the application, and may add `_meta`. Such an object is a `Root`, a type deprecated as of protocol version 2026-07-28.

```json
{
  "uri": "file:///home/user/projects/myproject",
  "name": "My Project"
}
```